"The markers are still in the code, so reuse must still be on," says the developer of a stargazing guide app after refactoring the function that assembles its prompts. He checked the numbers once, when the app was first set up, and has trusted the code since.

Markers prove nothing about results. With prompt caching on the Claude API, a `cache_control` breakpoint only helps when the bytes before it match an earlier request, and a miss still returns a successful response. The `usage` object in the response is the only ground truth that caching works. It reports `cache_creation_input_tokens` (written to cache), `cache_read_input_tokens` (served from cache) and `input_tokens` (processed uncached at full price).

He should reread those fields after this refactor and after every later change to prompt-assembly code, because caching that worked at setup typically breaks through a later edit.